**When private plugin code doesn't qualify for organization sync**

A Claude Team or Enterprise organization's plugin code may sit in a private repository that its synced marketplace has no permitted way to read. Plugin sources outside the private-access cases are fetched with no credentials, so they work only as public repos on bitbucket.org, gitlab.com, or github.com, and other hosts are rejected. The fix is to bring the plugin folders into the marketplace repository (a git subtree or a vendoring CI step works well) and edit `marketplace.json`:

```json
"source": "./plugins/my-plugin"
```

Each plugin then uses a relative-path source.